`model_binding_mismatch` and `prefix_binding_mismatch` look alike but report on different checks in Claude's preserved thinking. The first belongs to the model check (can this model read a block that another model produced?) and is expected after a model switch. The second belongs to the prefix check (is the conversation before the block unchanged?) and is the only one that counts as a finding about the harness, the code that builds each Claude API request. Filing the first kind as a harness bug confuses the two checks.